**Q: With the GC AI plugin for Claude, I assume I have to pick specific documents every time I use `ask`. Is that right?**

No, naming specific documents is optional. In the GC AI plugin for Claude, `ask` poses a legal question grounded in your GC AI knowledge base. You can direct it against particular documents when you want to, but you aren't required to. The plugin's Claude marketplace listing says `ask` is meant for legal research, summarization, or Q&A over your own files, playbooks and skills. A request to summarize one agreement fits that description, and so does a broader research question put to the knowledge base without any document named.